**One Bitbucket project, two rows**

Tomasz administers tooling for an agency that hosts client work on Bitbucket Cloud. His usage chart lists one project twice. One row has the address `bitbucket.org`. The other has `ssh.bitbucket.org` and no provider.

The split comes from older Claude Code versions. The chart uses the `vcs.*` repository attributes that Claude Code adds to its OpenTelemetry data when `OTEL_METRICS_INCLUDE_REPOSITORY=true` is set (v2.1.269 or later). Before v2.1.335, a Bitbucket Cloud remote on `ssh.bitbucket.org` reported that host in `vcs.repository.url.full`, and `vcs.provider.name` was omitted.

From v2.1.335, such a remote produces the same values as a remote on `bitbucket.org`, even though the hosts differ. Once the developers whose `origin` points at `ssh.bitbucket.org` upgrade to v2.1.335 or later, their new sessions land in the same row as everyone else's.